**Trying to debug a tool call through my Claude Platform MCP tunnel. Will inspecting traffic at cloudflared show me the MCP payload?**

It won't. In MCP tunnels (research preview), inner TLS, a TLS session carried inside the tunnel, spans Anthropic's back end and your proxy, and it terminates at the proxy. cloudflared and the tunnel edge (Cloudflare's edge servers) sit between those two ends on the wire, so they see only ciphertext. That holds for cloudflared even though it runs inside your network.

The proxy, the `mcp-proxy` container that routes requests by hostname, is the first place inside your network where MCP request payloads are readable. From there the request continues to your upstream MCP server.